**Splitting or trimming long lists for Claude Tag domain rules**

One hundred items is the most that a single list can carry when you add or update an allow or block entry in a Claude Tag Bundle, and one item is the least. A request with 150 path patterns fails, and so does a request that sends `[]` for the methods. Error handling can't rely on a code here, since the `400` response comes without one. This 1–100 range applies to every list in the entry's `match` field in the Claude Tag API, a beta for Claude Enterprise organizations only.